# Questions and answers about `settings-hipaa.json` in Claude Code

`settings-hipaa.json` is a sample managed settings file in the `examples/settings` folder of the anthropics/claude-code repository.

**How does it relate to the setup page for a HIPAA-ready organization?**
It includes that page's four keys: `forceLoginMethod`, `forceLoginOrgUUID`, `allowedProviders` and `cleanupPeriodDays`. Claude Code (local mode) then refuses sign-ins to other organizations, cloud providers, LLM gateways and custom base URLs.

**Is it the strictest configuration possible?**
No. The README says it "favors a working developer setup over the tightest possible one." Optional changes include lowering `cleanupPeriodDays`, the retention period for local session data, to a value such as `7`. Another is emptying `sandbox.network.allowedDomains` so that sandboxed commands reach no host. After that change, package installs and `git` against the organization's Git host fail inside the sandbox.

**What happens when fresh server-managed settings can't be fetched?**
`forceRemoteSettingsRefresh` makes Claude Code (local mode) exit at startup. The check isn't repeated later in the session, and it applies only to sessions that fetch server-managed settings.

**Which tools can Claude no longer use?**
The `permissions` block blocks Artifact, ShareOnboardingGuide, SendUserFile, WebFetch and Projects, which handles file uploads to a claude.ai project. Each of them sends content off the computer.

**What else does `permissions` do?**
It removes bypass permissions mode, and it keeps Claude's own reads and edits away from credential files and folders.

**Why is `CLAUDE_CODE_DISABLE_NONESSENTIAL_TRAFFIC` missing?**
The file doesn't set it, because the variable would turn off the auto-updater while leaving WebFetch on. WebFetch is blocked through `permissions` in this sample.